**Q: Can I keep our Claude Approvals policy files but stop the paid model runs they kick off?**

Yes, by taking the classifiers out. Classifiers are what a rule reads in an `if` condition or lists under `advisory`, such as `claude/code_review`. Remove `claude/code_review` and any other classifiers from your policy files, including lines like these from the starter policies:

```yaml
    override:
      - { if: "claude/code_review = pass", verdict: { claude: approves, seats: 1 } }
```

```yaml
    advisory: [claude/code_review]
```

Expect two consequences. The edit can change who has to approve a pull request: the `override` above is what lowers two people to one and lets Claude approve when its review passes. Removing the classifiers normally also stops automatic Code Reviews.